The use-case-triage skill of the ai-governance-legal plugin (anthropics/claude-for-legal) gates refusals as well as approvals. Before a user whose practice-profile Role is Non-lawyer receives a NOT APPROVED classification that cuts off a proposed AI use case, Claude is to ask whether an attorney has reviewed it and must not continue without an explicit yes. The skill calls this a symmetric gate. Its reasoning is that wrongly rejecting a use case is also a consequential error, and that the business will push back regardless of the triage call.